**Why a moved user still has the old Claude Desktop settings**

An admin moves a user to another directory group, and that user's running copy of Claude Desktop keeps its earlier settings. This is expected when configuration comes from a bootstrap server, the organization's HTTPS endpoint that chooses a profile by group. The next refetch notices the new membership, but the changed configuration applies only at the app's next launch. Nothing has to be pushed to the device again, because the bootstrap server selects the profile.